**No SDK for my language. What do I put in the headers?**

*Writing a thin HTTP wrapper for Claude Models on Google Cloud (Anthropic managed). What credential, which header, first call only or all of them?*

All of them. Each request carries a Google OAuth 2.0 access token in an `Authorization: Bearer` header, and the token has the scope `https://www.googleapis.com/auth/cloud-platform`. Leave out the `x-api-key` header that the Claude API uses.

On a machine with the gcloud CLI, this command prints a token from Application Default Credentials, Google's standard credential lookup:

```bash
gcloud auth application-default print-access-token
```

Place the printed value after `Bearer` in the header. These tokens are short-lived, so have your wrapper generate a new one when it needs it instead of storing one.